Registering test clients by hand has become a chore for Sofia, who tests HTTP-based Model Context Protocol (MCP) servers. She wants a client to identify itself with a web address she controls.

MCP authorization builds on the OAuth Client ID Metadata Document, IETF draft `draft-ietf-oauth-client-id-metadata-document-00`, which defines client IDs that are URLs. Sofia hosts a metadata document whose `client_id` is identical to its URL, including any trailing slash. Its `redirect_uris` must list the redirect URI, which for the MCP Inspector defaults to `http://127.0.0.1:6276/oauth/callback`.

```bash
npx @modelcontextprotocol/inspector --cli http://localhost:3000/mcp --transport http \
  --protocol-era modern \
  --client-metadata-url https://app.example.com/oauth/client-metadata.json \
  --method tools/call --tool-name add --tool-arg a=2 b=3
```

The authorization server must be able to fetch that URL from its own network. If it keeps a list of trusted client domains, the list must include the URL's host. `--protocol-era modern` selects the 2026-07-28 protocol.